An agent for a podcast studio has finished writing show notes, and the developer's publishing script already holds the ID of the resulting file. What remains is getting the text onto local disk so the script can post it.

For a file from a Claude Managed Agents (beta) session, a single run of an agent, the download is a `GET` request to `/v1/files/$FILE_ID/content`. cURL's `-o` option saves the response under a local name.

```bash
curl "https://api.anthropic.com/v1/files/$FILE_ID/content" \
  -H "x-api-key: $ANTHROPIC_API_KEY" \
  -H "anthropic-version: 2026-10-21" \
  -o downloaded_file.txt
```

The headers differ from those of the listing step. Downloading sends only `x-api-key` and `anthropic-version: 2026-10-21`. Listing a session's files with `GET /v1/files?scope_id=$SESSION_ID` also sends `anthropic-beta: managed-agents-2026-04-01`.